Marta, a front-end lead, spent her day in VS Code and wanted to handle Claude Code add-ons there. She also wanted a hint of how widely each one was used, and a way to pick up a Claude session that had been running remotely.

Claude Code 2.1.16 (January 22, 2026) added native plugin management support in VS Code. That release also let OAuth users browse and resume remote Claude sessions from the Sessions dialog. The remote session ability was added for OAuth users specifically, and Marta logged in that way, so she could open the Sessions dialog, find the remote session and resume it.

An earlier release, 2.1.10 (January 17, 2026), had added install counts to plugin listings in VS Code, along with a trust warning shown when installing plugins.